**Responding to `thread_unsupported_request`**

`thread_unsupported_request` (status 400) tells a client that message threads, in beta on the Claude Messages API, don't support something about the request. There are two remedies: remove the feature, or send the full conversation without `thread`. `error.details.unsupported` names the cause when the field is present, but it names only one, even if several conditions apply. The set of values can grow, and the right response to a value you don't recognize is to send the full conversation without `thread`.